A nonprofit's usage tracker saves each Claude session's app label once and never looks again. A Google Slides conversation from September 2026 sits under a generic label, while a fresh query shows a specific one.

In the Compliance API for Claude Enterprise organizations, a local session's `product_surface` is derived from its most recent activity, so it can change over the session's life. The Google values (`office_agents/google_docs`, `office_agents/google_sheets`, `office_agents/google_slides`) began to be recorded on October 5, 2026. A Google add-in session last active on or before that date can show plain `office_agents`. When its user works in it again, the label switches to the matching Google value.

The tracker should key rows on `id` and overwrite `product_surface` whenever a session is fetched again. Polling `GET /v1/compliance/apps/sessions/local` with overlapping `updated_at.gte` windows surfaces the resumed sessions whose labels may have changed.